A principal investigator has finished planning a new line of work and worries that the plans will sit in a folder once experiments start. For the first quarter, the Skill 9 Meta-Framework of the scientific-problem-selection skill, part of Anthropic's bio-research plugin, advises a specific routine.

He begins project execution with living documents, meaning planning files that are updated as the researcher learns, such as `Decision_Tree.pdf` and `Risk_Matrix.xlsx`. The decision tree, produced in Skill 5, gets updated monthly. The risk assessment from Skill 2 gets reviewed quarterly, which includes marking which assumptions have been tested. He also logs adversities along with the responses to them, the subject of Skill 6 and its Adversity Playbook. The routine follows one of the framework's stated principles, "Living > Static," which it glosses as updating as you learn.